File upload in Claude for PowerPoint, Claude's add-in for working in PowerPoint decks, is useful when one presentation is being built from multiple source documents. The user adds the reference files with the plus button, and Claude pulls the relevant information from them into properly formatted slides. Research reports, data exports and internal analyses are typical files to supply this way.